**Annotated listing: reading a trace the way the full viewer does**

In the Claude API `/claude-api hillclimb` workflow, a trace is a JSON list of conversation turns saved for one eval case. The listing below comes from a Claude app that drafts a chart and then saves a dashboard.

````json
[
  {"role":"user","content":"Sketch the chart first."},
  {"role":"assistant","content":"```svg\n<svg>...</svg>\n```"},
  {"role":"user","content":"Now build the page."},
  {"role":"assistant","content":"```html\n<h1>Sales</h1>\n```",
   "attachments":[{"kind":"html","ref":"v3/out/case_12.html"}]}
]
````

**Second turn.** The `content` holds a fenced `svg` block and the turn has no `attachments`. The full report viewer gives the block a "> Render" toggle without being asked. Blocks tagged `html` or `json` are treated the same way.

**Fourth turn, the attachment.** The dashboard is an output, so it is listed on the turn that produced it, and the viewer places it underneath that turn. The file has to exist on disk inside the variant directory, `v3/` here. Because its `kind` is `html`, it opens in a sandboxed scrollable iframe with a Hide/Show toggle. That toggle also accompanies the other kinds displayed in place: `image` and `svg` go inline, `pdf` uses the browser's native viewer, and `json` and `text` go in a `<pre>`.

**Fourth turn, the text.** The fenced `html` block gets no Render toggle. The viewer allows one slot per artifact: once a turn has `attachments`, inline rendering is suppressed for the fenced blocks in that turn's text. The page is displayed a single time, from the attachment, while the response text stays readable as plain source.